`attributionProject` names a claude.ai Project for usage reports, but Claude Code sends that Project to Anthropic only when a session meets four conditions together. The user signed in with a claude.ai account. The session isn't a cloud session, which has its own rule. `CLAUDE_CODE_ATTRIBUTION_HEADER` isn't set to `0`. Finally, Claude Code uses the Anthropic API provider itself, which rules out an LLM gateway, a Claude apps gateway, a custom `ANTHROPIC_BASE_URL`, Amazon Bedrock, Claude Platform on AWS, Google Cloud's Agent Platform and Microsoft Foundry.